An organization that wants its Claude Tag agents to reach internal systems without all using one shared API key can issue each agent a separate credential that expires after a short time. The mechanism for this is an open standard built on OAuth, named Workload Authorization Grant (WAG), which Anthropic's changelog listed as being in public beta for Claude Tag as of December 8, 2026.